The `"disabled"` thinking type works on Claude Opus 5 under one condition: the request's effort, set through `output_config.effort`, must be `high` or lower. At `xhigh` or `max`, the Claude API answers the combination with a 400. Claude Opus 5 otherwise thinks by default, so this value is how a request from the Anthropic Ruby SDK opts out.

```ruby
# Claude Opus 5: accepted at effort high or lower, 400 at xhigh or max
thinking: { type: "disabled" }
```